**Session list columns and controls**

In the Console session viewer for Claude Managed Agents, the session list is the overview of sessions. For each one it reports the ID, name, status, agent, tokens in and out, and cost. Two filters narrow it down, one by status and one by created, and a search finds a session by ID. Only Developers and Admins can open the viewer, which sits under **Managed Agents** -> **Sessions** in the Console sidebar.